**Q: We manage several accounts per household. I assume the wash-sale check in the rebalance review only reaches accounts where Claude actually pulled the tax lots, and flags it when some are left out?**

That assumption matches the instructions. The portfolio-rebalance-review skill in Anthropic's Claude for Financial Advisors plugin tells Claude to coordinate wash sales across every household account whose holdings and tax-lot detail it actually gathered. An account whose holdings or lots weren't gathered falls outside the check. When the check couldn't cover all of the household's accounts, Claude is told to say so. For example, if lot detail came back for some of a household's accounts but not others, the review should state that the wash-sale check did not cover them all.